A knowledge manager at a vaccine maker looks after shelves of internal documents that few colleagues ever open. He wonders whether any peer company has combined its own reference material with an AI model and got most of its staff to use the result.

Sanofi reports doing this with Claude, Anthropic's AI model. In Sanofi's words, Claude "paired with internal knowledge libraries" has become integral to the company's AI-driven transformation. The majority of Sanofi employees use it on a daily basis, and they reach it inside an internal app called Concierge. Sanofi says it is seeing significant efficiency gains across the value chain, which it attributes to optimizing its processes, and that the enterprise-wide deployment has enhanced how its teams work. The company describes the collaboration with Anthropic as augmenting human expertise.